**I'd like my logs to print a clickable trace link for each Claude Managed Agents session. Our API key belongs to a separate team workspace. What URL do I build?**

The pattern is `https://platform.claude.com/workspaces/default/agents/sessions/<session ID>`, but the `default` segment only fits API keys in the Default workspace. Since your key lives elsewhere, put your workspace ID in that position. In Ruby, after `client.beta.sessions.create` has returned `session`:

```ruby
workspace = "default" # replace with your workspace ID
puts "Trace: https://platform.claude.com/workspaces/#{workspace}/agents/sessions/#{session.id}"
```

The final segment is simply the session's ID, read from `session.id`. Developers whose key is in the Default workspace can leave `default` in place.